**Q: Our Git sync ran and the plugin has a new version stored, but Claude Enterprise members still get the old one. The plugin isn't pinned. What's going on?**

The version may be waiting for its content scan. With content scanning on, a plugin version stored by a Git synchronization or saved in claude.ai might wait: it is stored, and the served version (the one members receive) does not change. During the wait, the Plugins API shows different values for `latest_version_id` and `served_version_id`. On an unpinned organization-owned plugin, a version that does not wait is served at once.

Waiting also occurs elsewhere. On a member-owned plugin, versions from claude.ai or a Git synchronization can wait in the same way. On a pinned plugin, a version saved in claude.ai can wait too.